A spend limit for hosted code scanning should reflect how many repositories are connected and how large they are, according to Anthropic's AI-native SDLC playbook of August 2026. The reason is the billing model: scans are charged on consumption at Claude Mythos 5 rates. The limit is set when Extra Usage is turned on, which is one of the requirements for Claude Security.